The only certificate on a tunnel is about to expire, and the on-call engineer needs to swap it without interrupting traffic. The risk is real: a tunnel with no certificate refuses MCP traffic, and changing `ca_certificate_pem` to a different certificate destroys and re-creates the `anthropic_beta_tunnel_certificate` resource in the Anthropic Terraform provider.

Setting `lifecycle { create_before_destroy = true }` closes the gap. Terraform then registers the new certificate before archiving the old one, which works because a tunnel can hold two certificates that are not archived.

```terraform
resource "anthropic_beta_tunnel_certificate" "example_beta_tunnel_certificate" {
  tunnel_id          = anthropic_beta_tunnel.example_beta_tunnel.id
  ca_certificate_pem = var.tunnel_ca_pem

  # When the certificate changes, register the new one before archiving the old one.
  lifecycle {
    create_before_destroy = true
  }
}
```